The RBAC Groups API, part of the Claude API, is available to Claude Enterprise organizations only. That restriction covers its beta Add RBAC Group Member endpoint, `POST /v1/organizations/rbac_groups/{rbac_group_id}/members`, which adds a User to an RBAC Group. Before building on the RBAC Groups API, confirm that the organization making the calls is a Claude Enterprise organization, since no other kind of organization is supported.